**Q: No access to turn-scoped system messages in this project. If I tack reminders onto tool results instead, won't they pile up and conflict?**

They pile up by design. Without the Claude API beta `mid-conversation-system-clear-at-2026-08-21`, a per-turn reminder goes in the same user message as the tool results, as a `text` block positioned after the `tool_result` blocks. Earlier reminders stay in the history untouched, and a model with preserved thinking, such as Claude Fable 5.2, acts on the newest one.

Cleaning up old copies would be an edit to earlier turns. Preserved thinking checks each thinking block against the messages before it, so the reasoning after that edit would be lost or the request would fail. On Sonnet 5.5, this text-block form should not follow every tool result either.